**Q: Hi! I'm following the Claude Cookbook multi-document agents notebook in Jupyter, and the answer gets lost among all the log lines. How does the notebook show just the final answer in bigger text?**

It wraps the answer in an HTML paragraph and renders it with IPython's display helpers. In the "Multi-document agents" notebook (Python with LlamaIndex and Claude Opus 5.5, published March 2, 2024), `query_engine` is the top-level engine that routes a question to one city's agent, and `response.response` holds the final answer text:

```python
from IPython.display import HTML, display

response = query_engine.query("Who and when was Houston founded?")
display(HTML(f'<p style="font-size:20px">{response.response}</p>'))
```

The f-string places the answer inside a `<p>` element with a 20px font size. The notebook imports `HTML` and `display` once, during logging setup, and repeats the same `display(...)` line after each test query.